Custom skills for Claude, the expertise packages an organization writes to teach Claude its workflows, come with three management benefits. Version control lets the organization track changes to a skill and roll back if needed. Composability means that multiple skills can be combined to handle a complex task. Privacy means that the skills remain private to the organization that created them.